**What Claude does with shared genomic data**

Claude can do three kinds of work once a user shares genomic data and describes what they want to explore. It can analyze differential expression patterns, meaning the differences in gene expression between conditions such as adult and pediatric liver samples. It can create visualizations of the data. It can also search scientific databases to place the findings in context. The starting inputs are the data itself and a description of the research interest.